Skills, in Anthropic's guide "Building Effective AI Agents," are modular capability packages that an agent can use when needed, and the guide's illustrative single-agent research example uses three kinds. Research methodology skills guide systematic literature review approaches. Data correlation skills provide frameworks for identifying meaningful patterns. Business intelligence skills ensure that insights align with organizational priorities. According to the guide, these Skills let the agent apply proven frameworks rather than reasoning from first principles, improving both accuracy and efficiency.